Before linking his company's ERP system to Claude, a financial controller spends ten minutes hunting for an account number, assuming that the setup will ask for one. His company runs Oracle NetSuite, and he is using the Claude for Manufacturing plugin.

He can stop looking. According to the plugin's `known-systems.md` reference, the step is to enable the Oracle NetSuite connector in Claude's connector settings. There is no account ID to enter, because the sign-in picks the account.

The controller should also know that this connector is read and write, unlike the plugin's Infor M3 connection, which the plugin only reads from. The plugin's README says that every skill that would change something pauses first, and that nothing is written to a user's systems without their say-so. The reference adds that NetSuite is heavily customized per account, so he should expect custom fields.